# Already integrated ZDR? What carries over to EFS onboarding

A team that built zero data retention (ZDR) onboarding on the Claude API can reuse part of it for Enterprise Frontier Safeguards (EFS).

## Same requests

- **Downloading the eligibility list** uses the requests that ZDR uses.
- **Marking a user profile as eligible** also uses the ZDR request.

The order is flexible: create the customer's user profile and mark it afterward, or do both in a single request.

## Conditions to confirm first

- The organization is set up to offer EFS.
- The credential for onboarding calls comes from the organization that carries the customers' traffic and has the Developer role or higher.
- Anyone who marks customers by hand in the Claude Console does so as an Organization Admin.

## Where the API is the only option

Some customers buy API access from the platform. Their user profiles need `access_type` (`accessType` in the Java and PHP SDKs, `AccessType` in C# and Go), which the Console can't set, so these profiles are created through the API even if the team handles other customers in the Console.

## A symptom linked to ZDR

After marking, `programs.efs.status` on the user profile reads `pending` until Anthropic decides. When it doesn't leave `pending`, look at the fix for a mark made under the ZDR terms.

## When the list isn't needed

If Anthropic has told the platform that its customers apply directly, neither the eligibility list nor the matching script is required. The flow for customers who apply to Anthropic takes the place of the eligibility check, the create-and-mark step and the wait for approval.